`GET /v1/organizations/plugins/{plugin_id}/versions` lists a plugin's versions and tells a mirroring job which archives it lacks. In the Claude Enterprise Plugins API, call it whenever a plugin shows a `served_version_id` or `latest_version_id` that is new to you. Download each missing version a single time, because a version's files never change and every download counts toward the limit on read requests. Name the saved file by plugin and version ID; the `Content-Disposition` file name is derived from the plugin's name and is not unique.